`AskUserQuestion`, the tool an agent uses to collect decisions through structured questions with options, may not be available in headless runs. The Claude API skill's `latency-optimize` workflow defines a fallback for that situation: the agent asks one short question at a time. If the user said not to wait, the agent states its assumption and carries on with the work.